Who exactly has the problem? How frequently do they run into it, how badly does it affect them, and how do they handle it today? A founder able to supply all four answers can describe a startup problem as "real and specific" in the sense used by Anthropic's Founder's Playbook. That guide to building an AI-native startup makes the test one of its criteria for leaving the Idea stage, the validation phase before building.